**How to set up Claude for Government across a department**

These tasks draw on the administrative features that Anthropic described when Claude for Government became generally available on September 30, 2026. The order shown is one reasonable sequence.

1. **Connect sign-in.** The agency connects its own identity provider for single sign-on. Setup is self-serve and happens in the admin portal.

2. **Define user tiers.** Administrators create tiers with spend limits and model limits for each group.

3. **Map groups to tiers.** SCIM (System for Cross-domain Identity Management) group mappings set three things for each seat tier: rate limits, dollar caps and allowed models.

4. **Divide the prepaid usage.** Department-level administrators allocate prepaid usage to sub-agencies. Each sub-agency manages its own users, which matches how departments are organized.

5. **Set defaults.** Layered configuration establishes defaults for sub-agencies. Those defaults include what Claude can connect to and which features are available.

6. **Deploy the application.** It deploys through standard agency MDM (mobile device management) platforms.

7. **Move existing users.** Existing customers can switch to the desktop application and bring their conversation history along through an in-app import.

8. **Watch consumption.** Once people are working, administrators track usage by user and by model. Burndown alerts arrive before a balance runs low.